**`claude_ai_skill_plugins_scanning_enabled`**

`claude_ai_skill_plugins_scanning_enabled` names an entry in the `updates` array of a `ClaudeOrganizationSettingsUpdated` activity, one of the activities listed by the Compliance API at `GET /v1/compliance/activities`. The entry records a change to the organization's skill and plugin security scanning setting. Its `current_value` and `previous_value` fields are optional and take a boolean or null.

```json
{
  "type": "claude_ai_skill_plugins_scanning_enabled",
  "current_value": true,
  "previous_value": false
}
```